**Checking field values before a form is filled**

No values are written into the form until validation errors have been fixed. Claude begins with `python scripts/analyze_form.py input.pdf`, which saves the form fields and their locations to `fields.json`, and then enters a value for every field in that file. Next comes `python scripts/validate_fields.py fields.json`. Once its errors are resolved, `python scripts/fill_form.py input.pdf fields.json output.pdf` fills the form, and `python scripts/verify_output.py output.pdf` checks the result. Those five steps make up the PDF form filling workflow, Anthropic's example for Agent Skills that include scripts.